Three teammates edit their deploy system's Anthropic sign-in rule, and a site reliability engineer keeps a chat thread where each person is supposed to note changes. People forget.

The rule object carries its own record. The Claude API's beta Update Federation Rule endpoint (`POST /v1/organizations/federation_rules/{federation_rule_id}`) returns a federation rule, the binding between an external OIDC identity and Anthropic, with three timestamps and three matching actor fields:

| Timestamp | Actor field |
|---|---|
| `created_at` | `created_by_actor_id` |
| `updated_at` | `updated_by_actor_id` |
| `archived_at` | `archived_by_actor_id` |

Timestamps look like `2024-10-30T23:58:27.427722Z`. The team's update script can post `updated_at` and `updated_by_actor_id` from each response to the thread. An archived rule cannot be updated: the call returns 400, and a new rule must be created instead. Authentication takes an OAuth access token with the `org:admin` scope, for example from `ant auth login --scope org:admin`; Admin API keys do not work.